**Q: I assumed the error flag on tool results was only for crashes in my own code. If Claude's bash tool asks for a program that isn't installed, is that just normal output?**

Report it as an error. Shell failures count as failed tool calls for the Claude API bash tool, so return the shell's message as the `tool_result` content with `"is_error": true`. A missing command produces this block, sent inside a `user` message:

```json
{
  "type": "tool_result",
  "tool_use_id": "toolu_01A09q90qw90lq917835lq9",
  "content": "bash: nonexistentcommand: command not found",
  "is_error": true
}
```

Permission problems get identical handling. If the shell refuses access to a file, the content is its message, such as `bash: /root/sensitive-file: Permission denied`, and the flag is again `true`.